When Ingrid's provisioning job fails to bring a storage bucket into service with the Claude API, it records only "400", and several different problems share that number. The job calls Activate External Storage, the beta method `POST /v1/organizations/external_storage/{external_storage_id}/activate`, which verifies a pending bucket in the organization's own cloud account.

The method's own error codes are found in the response body, as the value of `error.details.error_code`. Reading that field lets Ingrid tell `storage_verification_failed` from `organization_not_eligible`, both of which arrive with HTTP status 400. Her handler also needs a fallback branch, because this method, like any other, can return the Claude API's general HTTP errors in addition to its specific codes.